SEP-1686 (Tasks) is a Model Context Protocol (MCP) proposal created on 2025-10-20. It has Final status and is preserved as a historical record of the experimental tasks feature shipped in the `2025-11-25` specification, so protocol changes made after finalization are not reflected in it. The proposal introduced the task primitive, which augments requests such as tool calls for call-now, fetch-later execution. Its design required no capability negotiation for tasks, which set them apart from tools, resources and prompts. The authors chose this to enable graceful degradation and per-request flexibility.